**New to this. I uploaded my CSV to Claude and I'm staring at the message box. What would a good first prompt actually look like?**

Here is one that works for exploring a CSV in the Claude app:

```text
Show me what this data is telling me. I'm looking for the strongest relationships in here. Can you give me a correlation matrix and let me click into any pair to see the scatter? Flag anything that surprises you. Don't hold back on making this readable; I'm presenting this to a committee.
```

It requests a correlation matrix (a grid covering every pair of variables) with scatter plots on click. Two lines do extra work: asking for surprises gets you Claude's interpretation, and naming the committee shapes how much the labels assume.